**`tls.crt` and `tls.key`: the pair that a renewal replaces**

`tls.crt` and `tls.key` are both issued anew when you renew your own server certificate on a Claude Enterprise MCP tunnel. Issue them from your certificate authority (CA) so that they meet the server certificate requirements, check the new certificate, and write both files to each install. Then read the `mcp-proxy` log on each install. It shows `TLS certificate reloaded` within 2 minutes of writing the files.